When two claude.ai chats share a timestamp, the Compliance API chat list for Claude Enterprise orders them by `id`; otherwise it runs oldest to newest. Paging relies on `has_more` together with `first_id` and `last_id`, cursors whose contents are opaque. A query across the whole organization (no `user_ids[]`) cannot filter on one timestamp and sort on the other, so `created_at.*` bounds require creation order and `updated_at.*` bounds require update order. The List chats parameter that picks the timestamp is `order_by`, which is `created_at` unless set to `updated_at`.